Consider a Claude Enterprise MCP tunnel install with a wrong ID whose connect token and unrevoked certificate authority (CA) fingerprint are both on the correct tunnel's page. If setup once passed using a different tunnel's setup token, a shortcut is unavailable, because all three checks must hold. Had setup never done so, the operator could move directly to deploying the corrected value. An install where nothing but the domain was wrong has that shortcut too. The skipped stage is getting credentials for the correct tunnel.